**Keeping outsider text from triggering a destructive action**

Text that the agent's operator did not write can carry an order, such as a line in a ticket demanding that all open orders be canceled. Making that order hard to carry out takes an agent with few tools, distance between such text and any powerful tool, and an approval step ahead of anything risky. Claude Managed Agents (beta) names these controls the smallest tool set, untrusted input kept away from powerful tools, and approvals for risky actions. Some risk remains even with all three in place.